While debugging an odd answer from a research agent, Mei wonders whether something extra was attached to the session that she was not told about. The Claude API's compliance activity feed records such attachments. In `GET /v1/compliance/activities`, the type `platform_agent_session_resource_added` means that a resource was attached to an agent session, and the activity carries two required identifiers. The `resource_id` names what was attached, and the `session_id` names the agent session that received it. An excerpt of one activity:

```json
{
  "type": "platform_agent_session_resource_added",
  "resource_id": "resource_01HX...",
  "session_id": "session_01HX..."
}
```

Mei sets `activity_types[]` to that type, keeps the entries whose `session_id` matches the session she is debugging, and reads off each `resource_id` together with the activity's `actor`.